A recruiter at a cleaning company clicks "Copy" on a job post and nothing happens. That evening, on a dark screen, she can barely read the same page.

Anthropic's small-business plugin addresses both failures in `artifact-style.md`, the style guide for pages its skills build. It says not to skip dark mode, noting that half its checklist "exists to prevent an unreadable page in the other theme." It also says not to assume the clipboard API works, because the sandbox can block it. Skills should test it and ship the fallback, which selects the text for manual copying:

```js
function fallbackSelect(btn) {
  const range = document.createRange();
  range.selectNodeContents(btn.nextElementSibling);
  const sel = window.getSelection();
  sel.removeAllRanges();
  sel.addRange(range);
  btn.textContent = 'Selected — press Cmd/Ctrl+C';
}
```

The copy button calls this function when `navigator.clipboard?.writeText` is missing or the write fails.